Priya has just added a tool called `mytool` to her Model Context Protocol (MCP) server and wants to try it from a terminal with a few inputs, without writing a throwaway client. The MCP Inspector CLI does this: `mcp-inspector --cli` connects, runs the one request named by `--method`, prints the result and exits. For `--method tools/call`, each input goes in a `--tool-arg` flag written as `key=value`. She doesn't mark types on the command line, because the tool's input schema (its declaration of properties and their types) decides how every value is typed.

```bash
mcp-inspector --cli <server> --method tools/call --tool-name mytool \
  --tool-arg key=value --tool-arg count=1 --tool-arg 'options={"format":"json"}'
```

Here `<server>` stands for her server target, such as `node build/index.js`. Without a global install, she would run the command through `npx @modelcontextprotocol/inspector`.